# Reading your proxy's access log during an Inference hooks connection test

You have an allow-all AI security server running, meaning an HTTPS service that reads each request from Anthropic and replies `{"action": "allow"}`. It sits behind a TLS-terminating reverse proxy on a host you control. The last step toward a first round trip is for your Claude Enterprise administrator (Inference hooks are limited to Enterprise organizations) to set the URL as the endpoint and run **Test connection**, which reports the verdict. Watch the log while that happens.

**Spotting the call.** Look for a `POST` with `User-Agent: anthropic-dlp/1`. Every request also has `Content-Type: application/json` and `Accept-Encoding: identity`. Custom headers show up if the administrator configured them, and `webhook-*` signature headers appear once the organization has a signing secret.

**Checking the path.** It should be the path in the configured URL, with nothing added. Anthropic uses no fixed suffix.

**Checking the status.** A redirect is a fault, because the configured URL must be the final destination.

**Seeing no entry at all.** Confirm that the URL uses `https://` on port 443 and that the certificate validates against the public CA trust store. If the host is ngrok or another reverse-tunnel service, Anthropic's network policy blocks it; move to a domain you control.

**Joining proxy and application logs.** The `webhook-id` header equals the body's `request_id`, an opaque per-frame string. The opaque `session_id` (conversation) and `tenant_id` (organization) are broader and can be null. Don't parse `session_id`; for Claude Code it is client-asserted and best-effort.

An allow result doesn't mean the server is ready to enforce: it still accepts unsigned requests until you add signature verification.